Step one in a telecom developer's plan reads "fetch all projects." The tool will stamp a department code on each claude.ai project, and she expects the endpoints that set the labels to enumerate the projects too.

They don't. The project tag endpoints of the Admin API, in beta for eligible Claude Enterprise organizations, read and set labels such as `cost_code` on a project whose ID the caller already has. No project listing is among them, so the ID has to come from somewhere else, and the place depends on the kind of project:

- **New projects experience** (one ongoing conversation in which Claude coordinates related work): the ID starts with `chan_` and can be copied from the project's claude.ai URL.
- **Classic project** (a bundle of chats): the ID starts with `claude_proj_` and comes from a claude.ai CSV export, the Analytics API or the Compliance API.